**Given a "chat created" event from Claude's Compliance API, how can I tell who did it?**

Look at the `actor` object in the `Activity` record, which is one event from the Activity Feed. For a `user_actor`, it holds `type`, `email_address`, `user_id`, `ip_address`, and `user_agent`:

```json
{
  "id": "activity_01DeFgHjKmNpQrStUvWxYzAb",
  "created_at": "2026-04-10T08:09:10Z",
  "organization_id": "org_01Wv6QeBcDfGhJkLmNpQrSt8",
  "organization_uuid": "abcdef01-2345-6789-abcd-ef0123456789",
  "actor": {
    "type": "user_actor",
    "email_address": "user@example.com",
    "user_id": "user_01TuVwXyZaBcDeFgH2JkLmN4",
    "ip_address": "192.0.2.34",
    "user_agent": "Mozilla/5.0..."
  },
  "type": "claude_chat_created",
  "claude_chat_id": "claude_chat_01CdEfGhJkMnPqRsTuVwXyZa",
  "claude_project_id": "claude_proj_01KGp4eZNug9ri4kE35RSppq"
}
```

Two fields share the name `type`: the top-level one names the event (`claude_chat_created`), and the nested one names the kind of actor. The record also carries `id`, `created_at`, `organization_id`, and `organization_uuid`, and this example adds `claude_chat_id` and `claude_project_id`.